To size the next quarterly estimated tax payment, add self-employment tax and federal income tax into a total estimated annual liability, take away what has already been paid, and divide the rest by the quarters that remain. When the payment being estimated is Q2, three quarters remain. A fictional sole proprietor who owes USD 49,097 and has paid USD 2,000 ends up with roughly USD 15,700 due. This formula is laid out in the quarterly estimate example of the tax-season-organizer skill, part of Anthropic's Small Business plugin.